A developer making a warehouse stock-count agent has unpacked his download and filled in the secrets file. His setup notes say to launch everything, wait two minutes, and hope.

The Docker Compose stack of self-hosted Claude Managed Agents gives a clearer signal in the server's log. From the release archive's `compose` directory, with `.env` in place, he builds and starts the containers and then follows the log of `cma-server`:

```bash
docker compose up --build -d
docker compose logs -f cma-server
```

The first command builds and starts the stack, which is the server, its PostgreSQL database, and the session workers. The second follows the server's output. He watches for a line with `msg="cma-server listening"`, and when it shows, he presses Ctrl+C to stop following the log.